The Console's Grants or Programs page (https://platform.claude.com/settings/grants) is the way into an Enterprise Frontier Safeguards (beta) application on Claude Platform on AWS and Claude Models on Google Cloud (Anthropic managed). On those two platforms, you can sign in to Anthropic's Verification Portal only from the Console. Click **Open Verification Portal** on that page and sign in. Then click **Apply** on the **Enterprise Frontier Safeguards** card, click **Start application**, and follow the prompts.